**Network access from a Claude Tag channel sandbox**

A channel sandbox in Claude Tag, the Claude app in Slack, reaches only allowed hosts, and Claude Tag settings contain no open-internet switch. To let Claude reach a public API, an Owner or Claude Tag admin adds its hostname to an access bundle as a domain. For broad web access, an Owner pins on the scope an environment whose network access level is **Full access**. Allow-all egress, a `*` domain entry, admits requests that go through Agent Proxy to any host, on the ports and with the methods it allows.